**Organization webhooks belong to the whole org, but keys attach to workspaces. So which key would even apply to them?**

The Default Workspace decides. For organization webhooks (beta) on Claude Platform, if your Default Workspace uses a customer-managed encryption key (CMEK), that key encrypts three fields of each endpoint: its name, its description, and its signing secret. Endpoint URLs, event types, and every other field are encrypted with Anthropic's key.

The feature itself stays available on the Claude API after you adopt CMEK. The dependency has a cost, though: for as long as Anthropic can't use your Default Workspace's key, endpoints that depend on that key lose their events. Factor that in before doing anything that makes the key unusable.